**`cmek_key_network_blocked` is about the path to the key**

`cmek_key_network_blocked` reports, as a 400 error on Claude Platform, that network access controls on your key management service blocked the request. A KMS firewall or an IP allowlist are examples of such controls. The customer-managed encryption key (CMEK) itself might be healthy. Fix it by allowing Anthropic's published IP addresses in the service's network rules, and contact Anthropic support if your configuration looks correct.